Lars wrote a script that checks his support bot's replies against reference text, and it fails good answers whenever they run longer than the reference. He needs grading that looks at meaning.

An LLM judge, a model that grades another model's output, handles this in the Claude Cookbook's "Retrieval augmented generation" guide (July 2, 2024). In the recorded end-to-end evaluation, Claude 3.5 Sonnet compared each Generated Answer from Claude 3 Haiku with a reference called the Correct Answer. It marked an answer correct when the core substance matched, even with extra details, provided those details did not contradict the Correct Answer.

One question concerned Anthropic's recommended embeddings provider. The Generated Answer named Voyage AI and added specifics about its model offerings that the reference lacked. Claude 3.5 Sonnet noted that the additions contradicted nothing and returned `<is_correct>true</is_correct>`. Results on current models can differ from that recorded run.